**A checkpoint archive under your control**

A checkpoint archive is your own collection of signed checkpoints from the Access Transparency transparency log (beta), kept in storage you control and added to regularly, for example daily. It records what the log said on a given day, which is the strongest evidence you can hold. Months afterward, a consistency proof starting at an archived checkpoint's tree size must still lead to whichever checkpoint the log serves then. If it does not, verification fails.